**What focus style does the Claude button have?**

*I'm testing keyboard navigation and want to confirm that what I see on "Sign in with Claude" is the intended look.*

The CSS for the Claude Platform OAuth (beta) buttons defines it through `:focus-visible`:

```css
.claude-button:focus-visible {
  outline: 2px solid var(--claude-button-text);
  outline-offset: 2px;
  box-shadow: 0 0 0 2px var(--claude-button-fill);
}
```

You should see a 2-pixel outline in the button's text color, sitting 2 pixels away from its edge, and a 2-pixel ring in the fill (background) color surrounding the button. On the light button that means a `#141413` outline and a `#FFFFFF` ring. On the dark one it's `#FAF9F5` and `#141413`. The outline keeps its size when you change the button's font size.